**Signature of a Go runner tool handler**

`func(ctx context.Context, input GetWeatherInput) (anthropic.BetaToolResultBlockParamContentUnion, error)` is the shape of a handler for the beta tool runner in the Anthropic Go SDK, with `GetWeatherInput` standing for the tool's own input struct. The handler reads arguments as typed fields such as `input.City`. To answer with text, it sets `OfText` on the returned union:

```go
func(ctx context.Context, input GetWeatherInput) (anthropic.BetaToolResultBlockParamContentUnion, error) {
    return anthropic.BetaToolResultBlockParamContentUnion{
        OfText: &anthropic.BetaTextBlockParam{
            Text: fmt.Sprintf("The weather in %s is sunny, 72°F", input.City),
        },
    }, nil
}
```